`evaluated_permission` and `evaluation` are two event fields in Claude Managed Agents. Both belong to the permission policies feature, whose policy types are `always_allow`, `always_ask` and `auto`, and which can be configured per tool. Because they are event fields, they appear on events, which Claude Managed Agents delivers in several types through its event stream.